Claude Opus 5.6 and Claude Sonnet 5.6 deliver thinking summaries late on the Claude API. A `thinking` block is the part of a response that carries Claude's reasoning, and with `display` set to `"summarized"` its `thinking` field holds a summary of that reasoning. On these two models, the summary for a block arrives once the reasoning in that block has finished. A request has no setting that makes the summary stream during the thinking itself.